# Post-incident review: the key went on the default workspace

This illustrative review concerns an organization on Claude Platform that used legacy zero data retention (Legacy ZDR), under which Anthropic doesn't store prompts or responses, and was adopting customer-managed encryption keys (CMEK).

**What was intended.** The team planned to key one workspace, `pilot`. That plan was valid. A Legacy ZDR organization can switch a single workspace to Standard data retention (30 days), attach its key, and accept the data retention terms during the attach step of setup, while its other workspaces keep Legacy ZDR.

**What happened.** The administrator ran the attach step against the default workspace instead of `pilot`.

**Impact.** Retention in the default workspace could not be turned off afterward. The restriction also covered requests from people who hadn't chosen a workspace. The organization's remaining workspaces were still on Legacy ZDR.

**Attempted fix.** Disabling retention in place was not possible, because any workspace with a key attached keeps data retention on.

**Recovery.** The team created a new workspace and moved its traffic there, which is the route back to a workspace that doesn't retain data.

**A question from the review.** One attendee asked whether a workspace could have had a key and zero data retention (ZDR) together. It could, through Enterprise Frontier Safeguards (EFS), a beta feature. EFS is ZDR and accepts a key, and Anthropic encrypts the workspace's Sealed Safety Data under that key before writing it to the customer's own bucket. Legacy ZDR can't share a workspace with CMEK.

**Action item.** A second person confirms the target workspace before any key is attached.